Tomás wrote a small importer that loops over the response body as if it were a list of cases, and it fails on the first run. He is calling List Review Cases (`GET /v1/compliance/review/cases`), the beta Claude API endpoint that returns the cases Anthropic sends about flagged messages. A 200 response is a JSON object with two top-level fields. `data` is the array of review case objects on the current page, and `next_page` is the pagination cursor.

His loop should read `data`, then send the `next_page` value as the `page` query parameter to fetch more. `next_page` is null on the last page. A page can be short or empty while the cursor is still set, so an empty `data` array isn't a signal to stop. A cursor works only with the filters and sort order of the request that returned it.